Management events and Data events are the two classes that AWS CloudTrail uses for Claude Platform on AWS operations.

- **Management events** are logged by default. They cover workspace, external key, telemetry destination, compliance, vault, webhook, and rate limit increase request operations.
- **Data events** are logged only with explicit data event logging configuration, which adds CloudTrail charges. They cover inference, batch, file, skill, model, user profile, and usage and cost report operations, plus Claude Managed Agents operations other than vaults and webhooks.